**Q: I want Claude Code to react to channel events overnight with nobody watching. If I add `--dangerously-skip-permissions`, every prompt goes away, right?**

Most of them do, but not all. For unattended use of channels (the research preview feature in which an MCP server pushes messages, alerts, and webhooks into a running Claude Code session), `--dangerously-skip-permissions` bypasses most permission prompts. Claude Code has a set of actions that no mode auto-approves, and those still apply with the flag on.

Use the flag only in environments you trust. When Claude does hit a permission prompt while you're away, the session pauses for your answer. An alternative is a channel server that declares the permission relay capability, which can forward prompts so you approve or deny them remotely.